**`prefix_mismatch_behavior` versus handling both outcomes**

`prefix_mismatch_behavior` is a Claude API request field that opts a request in to enforcement of the preserved-thinking check, which verifies replayed `thinking` blocks against the conversation that produced them. On Claude Fable 5.1, Claude Opus 5.5, Claude Sonnet 5.5 and Claude Haiku 5.5, leaving it unset makes the result of a failed check uncertain. An application on those models that neither sets the field nor keeps its history append-only must be ready for a 400 and equally for a response with no error, since one result promises nothing about later requests.